**Why a Claude Code sandbox path pattern can work on a Mac and fail on Linux**

A pattern such as `./src/*` that a developer writes on macOS doesn't necessarily cover the same files on a teammate's Linux or WSL2 machine. The cause is a platform difference in how Claude Code treats `*`, `?`, and `**` in its sandbox path lists. All three wildcards work on macOS, but Linux and WSL2 honor them only in certain positions, and the positions depend on whether the list governs reads or writes. The affected lists are the path arrays under the `sandbox.filesystem` key in a settings file.